Anika writes Node.js and wants a short function that fetches a Zoom token for her startup's backend, without hard-coding secrets. The Zoom plugin for Claude, in anthropics/knowledge-work-plugins, includes a JavaScript example for Server-to-Server (S2S) OAuth, Zoom's flow for automation on your own account:

```javascript
const axios = require('axios');
const qs = require('query-string');

const getToken = async () => {
  const response = await axios.post(
    'https://zoom.us/oauth/token',
    qs.stringify({
      grant_type: 'account_credentials',
      account_id: process.env.ZOOM_ACCOUNT_ID
    }),
    {
      headers: {
        'Authorization': `Basic ${Buffer.from(
          `${process.env.ZOOM_CLIENT_ID}:${process.env.ZOOM_CLIENT_SECRET}`
        ).toString('base64')}`,
        'Content-Type': 'application/x-www-form-urlencoded'
      }
    }
  );

  return response.data; // { access_token, expires_in, scope, token_type }
};
```

`axios.post` sends the request, and `qs.stringify` from the `query-string` package builds the form body. The three credentials come from `process.env` as `ZOOM_ACCOUNT_ID`, `ZOOM_CLIENT_ID` and `ZOOM_CLIENT_SECRET`, so Anika sets those environment variables first. `Buffer.from(...).toString('base64')` encodes the client ID and secret for the Basic header.